**Q: On our homegrown agent we spent weeks on efficiency plumbing such as caching. If we move to Claude Managed Agents, does that work start over?**

No. The harness in Claude Managed Agents, meaning the pre-built machinery that runs Claude as an autonomous agent, has built-in support for prompt caching and compaction. It also includes other performance optimizations, all aimed at agent outputs that are high in quality and efficient to produce.

That matters for the workloads the product targets: tasks that run for minutes or hours with multiple tool calls. These optimizations belong to the harness, alongside the agent loop, tool execution and runtime, so they are not a layer your team has to construct. Claude Managed Agents is currently in beta.